**Q: Our team loves Cowork. Since our Claude Enterprise plan is under a BAA, can we use it with protected health information, either on the desktop or in the cloud?**

Only on the desktop, and only with the right configuration. Cowork in Claude Desktop is an Eligible Service under Anthropic's Business Associate Agreement (BAA) only when the HIPAA configuration is applied to Claude Code (local mode) and Cowork (local mode) on a HIPAA-ready Enterprise plan. Without it, Cowork can still use Covered Models such as Claude Fable 5, but that use isn't covered, so keep protected health information (PHI) out. The BAA doesn't cover Cowork in the cloud, and the cloud version isn't available once the HIPAA configuration is applied.